Interior design studios use a mood-board app that writes room descriptions with `claude-sonnet-5-6`. The developer marks each call as paid by the studio, yet the Claude API answers 400 because nothing says which studio.

Linked billing, part of the Claude Platform OAuth beta, ties a customer's Claude organization to one of your user profiles, and `claude-sonnet-5-6` is a supported model. Setting `bill_to: "user_profile"` in `billing_policy` says that a customer pays, and a header identifies the customer:

```
anthropic-user-profile-id: <the studio's user profile ID>
```

Without it, the request fails with 400 `user_profile_required`. One exception applies: a request authenticated with the customer's access token doesn't need the header. Any request that sends `billing_policy` also needs the `user-profiles-billing-2026-10-01` beta header. As prerelease software, the beta might not be suitable for production use.